# Test plan for a remote session transcript client

This plan covers a client of `GET /v1/compliance/apps/sessions/remote/{session_id}/messages`, the Compliance API endpoint that returns transcripts of remote (cloud) sessions for Claude Enterprise organizations. Each case feeds the client a mocked response.

**Case 1: short page.** Request `limit=1000`, the maximum (the default is 100). Return 340 messages and a non-null `next_page`. The client must request the next page. A response that reaches its size limit ends early, so a low message count proves nothing, and only a `null` `next_page` ends the loop.

**Case 2: tied and inverted timestamps.** Return two messages with the same `created_at`, followed by one stamped slightly earlier. The output must match the order received. These values are commit timestamps, and neighbors can share or slightly invert them. Run the case in the default oldest-first order and again with `order=desc`.

**Case 3: truncated tool input.** Return a `tool_use` block with `"truncated": true`. The client must not hand its input to a JSON parser, because a cut-off input is not valid JSON. It may skip parsing, or raise `tool_use_input_max_bytes` and refetch.

**Case 4: cap configuration.** Leaving `tool_use_input_max_bytes` and `tool_result_max_bytes` unset yields 10,000 bytes each. A setting meaning "as much as possible" must be sent as `-1`, which asks for the server maximum of about 1 MiB for each string. It must never be sent as `0`, which the API answers with 400 Bad Request.

**Case 5: 404 Not Found.** The client must not log the session as deleted on this status alone. The same 404 is returned for `pending` sessions, for sessions that do not exist, and for sessions in organizations that the key cannot read.